A tool call should go ahead only after an explicit yes when a Claude Managed Agents session pauses it for your decision. Go code gets that behavior by treating refusal as the starting point: `anthropic.BetaManagedAgentsUserToolConfirmationEventParamsResultDeny` is assigned first, and a passing check replaces it with `anthropic.BetaManagedAgentsUserToolConfirmationEventParamsResultAllow`. The chosen value goes into the `Result` field of the confirmation (Anthropic Go SDK, beta).

```go
decision := anthropic.BetaManagedAgentsUserToolConfirmationEventParamsResultDeny
if approve(current) { // your own check on the paused event
    decision = anthropic.BetaManagedAgentsUserToolConfirmationEventParamsResultAllow
}
confirmation := &anthropic.BetaManagedAgentsUserToolConfirmationEventParams{
    ToolUseID: current.ID,
    Result:    decision,
}
```